`BetaManagedAgentsAgentToolsetDefaultConfigParams` is an object in Anthropic's beta Managed Agents API that holds the default configuration for all tools in a toolset. It has two fields, `enabled` and `permission_policy`, and both are optional. The `enabled` field is a boolean or null that says whether tools are enabled and available to Claude by default, and it defaults to true if not specified.

```json
{
  "enabled": true
}
```